Someone installs Kenji's Claude Code plugin in a fresh project and never writes a configuration file, and Kenji still wants the plugin to work. The plugin-settings skill, one of the skills in plugin-dev, advises providing sensible defaults when the settings file doesn't exist. The script tests for the file first. If it is missing, the script assigns default values directly; otherwise it reads them from the file. `STATE_FILE` holds the path, such as `.claude/my-plugin.local.md`:

```bash
if [[ ! -f "$STATE_FILE" ]]; then
  # Use defaults
  ENABLED=true
  MODE=standard
else
  # Read from file
  # ...
fi
```

In this example, a project with no settings file gets the plugin enabled and in `standard` mode.